**Headless build/evaluate loop with `claude -p`: what does the script look like?**

The anthropics/cwc-long-running-agents README gives this example wrapper:

```bash
while grep -q '"passes": false' test-results.json; do
  claude -p "Read PROGRESS.md and build the next unfinished feature per CLAUDE.md."
  VERDICT=$(claude --agent evaluator -p "Review the most recent commit against its spec.")
  [ "$(echo "$VERDICT" | head -1)" = "PASS" ] || echo "$VERDICT" > NEXT_FINDINGS.md
done
```

The loop continues while any feature in the contract file, `test-results.json`, is still marked `"passes": false`. The first `claude -p` call is the builder, which reads the progress notes in `PROGRESS.md` and takes the next unfinished feature. The second call runs the evaluator subagent on the most recent commit. Unless the first line of its verdict is `PASS`, the whole verdict is written to `NEXT_FINDINGS.md`. Each pass is a fresh context.